**Q: If we haven't told Claude for Manufacturing which ERP field holds cost, it tries standard cost first and works down from there. Have I got that right?**

Yes. When the ERP cost fields are not configured, three skills in the Claude for Manufacturing plugin follow a fixed order: `quote-build`, `supplier-quote-request` and `daily-production-report` read standard cost, then average cost, then last purchase price. For each figure, they name the field it came from.

One guard applies throughout: these skills never treat a field equal to the sell price as a cost. The rule is the "ERP scope: cost fields" row of the degradation map, the table in the `onboarding` skill's config profile that sets what skills do when a setting is missing.